Suppose the text of a job is stored in a Python variable `task` and a Claude Managed Agents (beta) session already exists. Open `client.beta.sessions.events.stream(session.id)` with a `with` statement, deliver the text while the stream is open, and iterate the stream until an event of type `session.status_idle` appears. The delivery wraps the text in a content block inside a `user.message` event and uses `client.beta.sessions.events.send()`:

```python
client.beta.sessions.events.send(
    session.id,
    events=[{"type": "user.message", "content": [{"type": "text", "text": task}]}],
)
```